After finishing a Model Context Protocol (MCP) server that reads weather-station data, Tomoko described it in a free-form README: a name at the top, install notes in the middle, and settings scattered through the text. A directory maintainer told her that software cannot parse this consistently. The format meant for the job is `server.json`, the MCP Registry's standardized way of describing a server. It covers four things: the server's identity, its packages, its runtime configuration, and its capabilities. Tomoko can move the details from her README into that structure. She has also heard of Server Card, a format owned by a separate group. The Registry Working Group coordinates `server.json` with the Server Card Working Group so that Server Card stays a coherent subset of `server.json`.